Besides the SDKs and raw HTTP requests to `/v1/memory_stores`, a shell offers another way to manage the text files that Claude Managed Agents keeps across sessions. Those files live in memory stores, a public beta feature scoped to a workspace and mounted into a session's container when attached. From the command line, the tool is the `ant` CLI, and the relevant commands begin with `ant beta:memory-stores`.